**Why lost reasoning is counted per conversation, before any fix**

Counting failed requests exaggerates the damage from edited history, because one stale `thinking` block fails again on every later request that replays it. On Claude models with preserved thinking (Claude Sonnet 5.5, for example), where replayed blocks must match the conversation that produced them, progress is judged per conversation instead. Take one test slice with the harness still unchanged and note what fraction of its conversations break at least once and on which turn each first does so. That pair of numbers is the baseline of the preserved-thinking migration.